**`per_page` on Zoho Books invoices**

`per_page` sets how many records the Zoho Books connector returns on each page. The Zoho Books reference of the month-end-prep skill, in Anthropic's small-business plugin, says it goes up to 200 on invoices but has a default of 10. The skill therefore tells Claude to set the parameter explicitly and to page on `has_more_page`, continuing until `page_context.has_more_page` is false.